The third-party analytics setting in an organization's Claude settings affects Claude for M365 users with a Claude account sign-in. When it turns third-party analytics off, the add-in stops sending error reports and most usage events. The add-in applies it once the organization's settings have loaded, so earlier events, such as those during sign-in, can still be sent. It doesn't stop everything: feature-flag requests, identifiers on model requests, a small set of usage events, and the traces, logs, and metrics sent to Anthropic (other than crash log records) continue. Members managed from the Enterprise Admin Console are not covered by the setting.